**A sign that a tool will work on all Claude surfaces**

One quick way to tell that a tool can be used with Claude on the web, on mobile, in Cowork, in Claude Desktop and in Claude Code is to check where it is listed. Tools in one particular catalog are connected as remote connectors, which are web-based and need no extra setup per surface. That catalog is the Connectors Directory.